**Taking a tool away and bringing it back**

An application can withhold a tool for part of a Claude conversation and restore it afterward. Withdrawal identifies the tool by pointing at it, as in `{"type": "tool_reference", "name": "get_weather"}`, and a full definition isn't what you send. Restoration happens in a later system message through a `tool_addition` block, which can either define the tool again or re-offer it. The block that performs the withdrawal is `tool_removal`. It keeps this reference form in the Messages API's `inline-tools-2026-09-15` beta, available on models with mid-conversation system message support.